Puzzle designers at an escape-room company brainstorm with Claude for hours. The C# service behind their chat has the Claude API condense the history, and its developer wants a success-or-failure indicator. The first idea was to print the condensed text and judge by eye.

That feature is compaction (beta), and the C# SDK signals its outcome more simply. `TryPickCompaction` narrows a response block to a `BetaCompactionBlock`, whose `Content` is null when compaction failed. A null check therefore gives the status. Printing the text is the wrong move, because that content may include secrets and should not be displayed or written to logs.

```csharp
// block is a BetaContentBlock from a BetaMessage's Content
if (block.TryPickCompaction(out BetaCompactionBlock? compaction))
{
    Console.WriteLine($"compacted: {compaction.Content is not null}");
}
```

The output is a boolean: true when content is present, false after a failure.